Before Claude API requests can be attributed to an end customer, you need an ID for that customer, created once and saved on your customer record where all service instances can read it. Whether to set `access_type` depends on the relationship: a company purchasing API access from you requires `"passthrough"`, while someone using your product gets the default `application` type when the argument is absent. The Anthropic Python SDK call that produces the ID is `client.user_profiles.create(...)`, shown here for an `application` user profile:

```python
client = anthropic.Anthropic()

profile = client.user_profiles.create(
    external_user_details={"reference_id": "cust-8f2a1c", "country": "US"},
)

print(profile.id)
```